**Our mapping from feed names to Claude Tag settings crashed on `is_virtual`. What should it map to?**

Map it to nothing, because `is_virtual` isn't a setting. It can sit beside the real names in the `updated_fields` of `ccr_agent_updated`, and it says that nobody had stored a setting or attached a Bundle there before your request to the Claude Tag API (beta, Claude Enterprise organizations only).

Expect it in two situations. One is a Slack channel that had no settings when it was set up, for example by Claude's first use, by a person adding Claude, or by the API. The other is a workspace in which Claude was never used, unless connecting its Enterprise Grid set it up. Skip the name when translating, or keep it as a separate flag.